One field stands between a fantasy-football newsletter's Java developer and an experiment. The field is documented, but she wants to fill it with a shape of value that the typed setter wasn't made for, and she is about to write the HTTP call by hand.

The Anthropic Java SDK already allows this. When a documented JSON body parameter needs an undocumented or unsupported value, its own builder method accepts a `JsonValue`, the SDK's raw JSON type. As an illustration, this puts a single string where a list is documented:

```java
import com.anthropic.core.JsonValue;
import com.anthropic.models.messages.MessageCreateParams;
import com.anthropic.models.messages.Model;

MessageCreateParams params = MessageCreateParams.builder()
    .maxTokens(1024L)
    .addUserMessage("Recap this week's matchups")
    .model(Model.CLAUDE_OPUS_5_6)
    .stopSequences(JsonValue.from("STOP"))
    .build();
```

A Messages request has three exceptions: `model`, `maxTokens`, and a non-null `thinking` value. The SDK reads them before sending, so `create()` and `createStreaming()` throw an `AnthropicInvalidDataException` if a `JsonValue` replaces one.